A startup founder has promised investors a demo with live video next week and must tell her one engineer which route to take. She wants rough time estimates before choosing.

The Zoom plugin's pre-built video UI guide compares three approaches. The Zoom Video SDK UI Toolkit, a set of ready-made video interface components, takes an estimated 1-3 days and low effort, because it is a drop-in solution. The Meeting SDK takes 3-5 days at medium effort and embeds Zoom Meetings in the app. The raw Video SDK takes 2-4 weeks at high effort, since the team builds all of the UI itself. By those estimates, the UI Toolkit fits her deadline most comfortably, the Meeting SDK could fit if embedded Zoom Meetings are what she wants, and the raw Video SDK would not be ready in time.